**What does "prompt engineering" actually cover when you work with Claude? Any concrete techniques?**

Prompt engineering is the toolkit for crafting effective prompts for Claude. Two examples of its techniques are multishot prompting and structuring a prompt with XML tags, and there are many other best practices alongside them. What they have in common is their purpose: they help Claude understand exactly what you are asking for and how you want it to respond.

Keep in mind that these are techniques for writing. Finding out how well the finished prompt performs is a separate practice called prompt evaluation, which measures a prompt's effectiveness through automated testing.